**The signed payload: `{webhook-id}.{webhook-timestamp}.{raw body bytes}`**

The signed payload is the byte string that an Inference hooks signature covers, hashed with HMAC-SHA256. An AI security server (the HTTPS service that returns verdicts for a Claude Enterprise organization) rebuilds it from two header values and the request body, with a dot between the parts. The body goes in exactly as received, ahead of any JSON parsing or re-encoding. In this Python fragment, `message_id` is the `webhook-id` value, `timestamp` is the `webhook-timestamp` value, `body` is the raw bytes and `key` is the decoded signing secret:

```python
payload = f"{message_id}.{timestamp}.".encode() + body
digest = hmac.new(key, payload, hashlib.sha256).digest()
```